For a self-hosted Claude Managed Agents server to email alerts from `cma-server@example.com` to `alerts@example.com`, it needs the SMTP host, the sender, the recipients and, when the SMTP server requires sign-in, a username. For those emails to link to the console on your server, it also needs that console's address. Both go in the server's settings file:

```yaml
mail:
  host: smtp.example.com
  from: cma-server@example.com
  recipients:
    - alerts@example.com
  username: mailer
console:
  url: https://cma.example.com
```

The SMTP details belong under `mail`, and the link target is `console.url`.